Three new Zoom releases have appeared since a product manager at a fitness-streaming startup last looked, and she needs to judge which ones might break the app and which are low-effort.

The version policy in the SDK Upgrade Guide, a reference file in the partner-built Zoom plugin in Anthropic's knowledge-work-plugins repository, sorts Zoom SDK releases into three kinds. According to the guide, major versions may contain breaking changes. Minor versions add new features and remain backward compatible, meaning existing code is meant to keep working. Patch versions contain bug fixes.

So the release she should look at hardest is a major one, such as a move from v2.x to v3.x. The guide also notes that Zoom releases SDK updates regularly and says to check the official changelog at https://developers.zoom.us/changelog/ before any upgrade, whatever its size.